Sometimes nobody can say beforehand which sites a Claude Managed Agents job will read, so the `allowed_hosts` list used by `limited` networking cannot be filled in. An alternative exists, at the cost of opening outbound traffic fully for the entire sandbox rather than just the web tools. Secrets and sensitive files should therefore stay outside it. An assistant setting this up for a user should offer the option with that warning and leave the decision to them. The mode is named `unrestricted`.